A telehealth developer spots a newly released Claude API capability, still labeled beta, that would shorten her visit-note pipeline. Her organization has HIPAA readiness enabled, and a trial request with dummy data succeeded.

Before she sends real notes, she needs to check eligibility. Features in beta are generally not covered under the Business Associate Agreement (BAA) unless Anthropic's feature eligibility table explicitly lists them as eligible. A successful request isn't proof of coverage, so the trial settles nothing. The signed BAA is the official source of truth, and the HIPAA Implementation Guide also shows which features are covered. If the beta feature isn't listed as eligible, protected health information should stay out of it.

Her compliance review should record one more exclusion: flagged content and legal holds fall outside HIPAA readiness coverage, under retention rules that apply regardless of arrangement.